Repository settings can't switch Claude Code's OpenTelemetry export on, but they can switch a single signal off. That holds only while the variable involved isn't set by managed settings, by a `--settings` file, or by the environment Claude Code starts from. The method is to give the signal's exporter selector the value `none`; for logs, the selector is `OTEL_LOGS_EXPORTER`.

```json
{
  "env": {
    "OTEL_LOGS_EXPORTER": "none"
  }
}
```